Jonas applied his manifests, and the new pod has been sitting in `ContainerCreating` ever since. His first impulse is to drop in the missing credential right away so that it starts.

For the example pod of the Claude Code self-hosted Agent Proxy, this state is expected: the pod stays in `ContainerCreating` until the Secret holding the Agent Proxy key exists. The order matters. Jonas first limits the pod's network access, such as with a NetworkPolicy. Only then does he place the key in a Secret named `agent-proxy-key` in the `agent-proxy` namespace. In his own terminal, this command reads the key without echo:

```bash
read -rs KEY && [ -n "$KEY" ] && printf '%s' "$KEY" | kubectl --context '<context>' -n agent-proxy create secret generic agent-proxy-key --from-file=agent-proxy-key=/dev/stdin; unset KEY
```

He avoids `kubectl apply`, which by default copies the value into an annotation, and `--from-literal`, which puts it on the command line.